Anthropic's Python SDK and TypeScript SDK each provide two beta classes for tool-based automation: one for the browser use tool and one for the computer use tool. The classes are meant for developers who build on those tools. Anthropic announced them in the Claude changelog on October 7, 2026, with beta status.